# The Back Half of a Competitive Brief: Sections 3 to 7

The marketing plugin in Anthropic's knowledge-work-plugins GitHub repository includes a skill called competitive-brief, triggered with `/competitive-brief`. It instructs Claude to research competitors and write a brief in a fixed order. An executive summary and the competitor profiles come first. Five more sections follow: 3. Messaging Comparison Matrix, 4. Content Gap Analysis, 5. Opportunities, 6. Threats and 7. Recommended Actions.

Section 3 is a table with one column per company and five rows: primary tagline, target buyer, key differentiator, tone/voice and core value proposition. The skill attaches a condition to it. The user's own company gets a column only if the user provided their positioning context.

Section 4 turns from messaging to published content. It records topics that competitors cover and the user does not (or vice versa), content formats that competitors use and the user could adopt, and keywords or themes that competitors own versus opportunities they have missed.

Sections 5 and 6 form a pair. Opportunities lists positioning gaps the user can exploit, messaging angles competitors have not claimed, audience segments they are underserving, and content or channel opportunities. Threats looks the other way, at areas where competitors are strong and the user is vulnerable, at trends that favor the competitors' positioning, and at recent moves that could shift the market.

The brief closes with Section 7, which calls for 3-5 specific, actionable recommendations based on the analysis. The skill names two kinds: quick wins, meaning things the user can act on this week, and strategic moves, meaning longer-term positioning or content investments.